**`setup init` flags**

`setup init` creates a tunnel and its certificates for MCP Tunnels (private beta), which connects Claude to private-network MCP servers. It takes these flags:

- `--api-url`: Anthropic API base URL, also read from `API_URL`. Required.
- `--api-token`: API token with tunnel scope, also read from `API_TOKEN`. Required.
- `--output`: `dir:/path` or `k8s-secret:NAME`. Defaults to `k8s-secret:mcp-gateway`.
- `--cert-duration`: server certificate validity. Defaults to `2160h` (90 days).
- `--token-version`: change-detection string, none by default. A new value triggers tunnel token rotation.